**Why a workflow agent did not leave a SUMMARY.md behind**

Converted documents, code and data files produced by agents in a Claude Code dynamic workflow are saved to disk as usual. Findings are treated differently. During the Claude Cookbook's runs, an agent trying to write a report-like file such as `SUMMARY.md` received an instruction to give the content back instead. The reason is that the JavaScript script coordinating the workflow needs results in its own variables, for example to pass verdicts to a later stage. The channel for that is each agent's return value.